A recipe-planning service asks Claude for typed shopping orders. Some calls carry a flag meant to make the reply arrive piece by piece, and others set the same flag to false. After the move to the `anthropic` Python SDK 1.x, neither kind of call is accepted.

The `stream` argument of `messages.parse()` and `beta.messages.parse()` is gone in 1.x. Even in 0.x, `stream=True` never streamed. The fix depends on the old value, where `Order` is a Pydantic model:

```python
# stream=False: drop the argument
result = client.messages.parse(..., output_format=Order)

# stream=True: use the streaming helper
with client.messages.stream(..., output_format=Order) as stream:
    message = stream.get_final_message()
```

The `messages.stream()` helper supports the same structured-output types as `parse()`, so the `Order` class is passed to it unchanged through `output_format`.